The platform lead at a game studio notices that several teams have Claude reach out to remote tool servers straight from their API requests. He wants to pause that across the studio and has started drafting a chat message asking each team to edit its code.

One switch in the Claude Console does the job. These requests use the MCP connector, a beta feature that connects the Messages API to remote Model Context Protocol servers. An organization admin can open the **Capabilities** page and turn off **Allow access to the MCP connector**. The setting starts out on, and a change can take as long as an hour to apply, so requests may keep succeeding for a while. It exists only on the Claude API, Claude Platform on AWS, and Claude Models on Google Cloud (Anthropic managed).